**We run Claude Haiku 4.5 without the interleaved thinking beta. Are we limited to one tool call per turn?**

No. Claude can chain tool calls with or without interleaved thinking, which is the feature that lets it reason between one tool result and the next step. Interleaving changes where thinking appears in the turn and isn't a prerequisite for multi-step tool use.

Without it, Claude thinks once, at the start of its turn, and can then make its calls one after another. With it, Claude can think again after each result. For Claude Haiku 4.5, as for Claude Opus 4.5, interleaving requires the deprecated extended thinking together with the beta `interleaved-thinking-2025-05-14`. Skipping those costs you the thinking between calls, while the chain of calls itself still works.